The Bitly plugin for Claude includes seven link analytics tools, and every one of their names begins with `link_`. They are `link_metrics`, `link_clicks_summary`, `link_countries`, `link_cities`, `link_devices`, `link_referrers` and `link_referring_domains`. Analytics is one of the areas that the plugin's Claude marketplace listing says its tools span, together with link creation and organizational management.